**Passing routing context along with a Claude Code channel event**

A chat message or alert often needs context beside its text: which chat it came from, who sent it, how severe it is. In a Claude Code channel, a research preview feature in which an MCP server pushes events into a session, such details travel as attributes on the `<channel>` tag that wraps the event in Claude's context. The server supplies them through the `meta` param of `notifications/claude/channel`, one attribute per entry, while the text between the opening and closing tags comes from the `content` param.

```ts
// TypeScript
params: {
  content: 'build failed on main',              // tag body
  meta: { severity: 'high', run_id: '1234' },   // tag attributes
}
```